**Checking a hand-written retry wrapper**

Lucia maintains an invoice-reading job whose author wrapped every Claude call in a loop that sleeps, doubles the delay and tries again after timeouts. The job uses the Anthropic TypeScript SDK, and she wonders how much of the loop overlaps with the client.

Retry handling grew over three releases. Version 0.6.5 (2023-10-11) added retries on 408 Request Timeout and handling of `retry-after` with a date. Version 0.8.0 (2023-10-24) changed retry behavior to exponential backoff, meaning waits that lengthen between attempts. Version 0.28.0 (2024-10-04) began sending a retry count header and allowed overriding it.

Lucia's first step is to read the installed version. If it is 0.8.0 or later, both 408 retries and exponential backoff had already been added, and her wrapper duplicates that behavior. The retry count header requires 0.28.0 or later.